The macOS Join/Start Pattern is an example in the Meeting SDK skill of the Zoom plugin, a Claude plugin for planning, building and debugging Zoom integrations. The plugin lives under `partner-built/zoom-plugin` in Anthropic's knowledge-work-plugins GitHub repository. The example describes two flows for a Zoom Meeting SDK app on macOS: joining a meeting as an attendee and starting a meeting as a host. A set of guardrails follows the two flows, covering the SDK secret, delegate callbacks and cleanup.